**`Memories.New` for Bedrock memory stores (Anthropic Go SDK, beta)**

`client.Beta.Bedrock.MemoryStores.Memories.New` creates a memory in a Bedrock memory store. This beta method of the Anthropic Go SDK takes a context, the ID of the store as a string, and a value of type `anthropic.BetaBedrockMemoryStoreMemoryNewParams`. It sends `POST /v1/memory_stores/{memory_store_id}/memories` and returns a pointer to an `anthropic.BetaManagedAgentsMemory` together with an `error`.

```go
client.Beta.Bedrock.MemoryStores.Memories.New(
    ctx context.Context,
    memoryStoreID string,
    params anthropic.BetaBedrockMemoryStoreMemoryNewParams,
) (*anthropic.BetaManagedAgentsMemory, error)
```